`format = "jwks"` on a SPIRE Server BundlePublisher plugin causes the JWT signing keys to be pushed to external storage each time SPIRE rotates them. The plugin can be `aws_s3`, `gcp_cloudstorage`, or `k8s_configmap`. For Workload Identity Federation with the Claude API, this is the first half of automating an inline JWKS (JSON Web Key Set) without a public discovery endpoint. The second half is a separate step: updating the Anthropic federation issuer's inline keys through the Admin API.